`type` is a read-only String attribute on each entry of `items` in the `anthropic_beta_claude_tag_bundle_targets` data source, part of the Anthropic Terraform provider (public beta). It has two available values, "slack_channel" and "slack_workspace". These match the two kinds of place that a Bundle Target, the record of a Bundle's attachment, can refer to: a Slack channel or a Slack workspace.

```hcl
data "anthropic_beta_claude_tag_bundle_targets" "example" {
  bundle_id = "capp_..."
}

output "target_types" {
  value = data.anthropic_beta_claude_tag_bundle_targets.example.items[*].type
}
```